**Smaller requests, slower starts**

*Weird result: I added code that cuts the oldest messages before every Claude API call. Requests are smaller, but time to first token got worse. How?*

Your trimming is defeating prompt caching. The cache covers a prefix, the start of the prompt, and cutting old messages on the client changes content that was already sent. Doing it on every turn restarts the cache on every turn, so the history you kept is reprocessed each time, and every uncached input token adds to time to first token. That makes per-turn client-side trimming an expensive way to shrink history when latency matters. If the conversation has to get shorter, look at context editing or server-side compaction, which restart the cache only when they act.